**Q: Every part in the run passed inspection. So there's nothing for a control chart to find, correct?**

Not according to the root-cause-capa skill in Anthropic's Claude for Manufacturing plugin. It holds that the point of SPC (statistical process control) is "to catch the process that is fully in spec and clearly heading out." Its example is a run in which every part passed, yet the last forty measurements sat above the centreline and were trending. The skill treats that as a different finding from a single bad part. It also notes that no individual inspection would ever flag it, so a clean inspection record does not rule out a drifting process.